# Uploading a file to the Claude API

The Claude API accepts files at its Upload File endpoint, `POST /v1/files`. The request body is `multipart/form-data`, a format that divides the body into named parts. A successful call returns a `FileMetadata` object describing the stored file.

Two form parts are defined. The first, `file`, carries the contents of the upload in binary format. With curl, the part is written `-F 'file=@/path/to/file'`, where the `@` tells curl to send the contents of the file at that path.

A form part can carry a `filename`, and the Claude API applies two rules to it. Only the final path component is kept, so a part whose `filename` is `reports/2025/document.pdf` is stored as `document.pdf`. If the `filename` is absent or empty, the API replaces it with `unnamed` and adds the extension that belongs to the file's stored `mime_type`, provided that extension is known.

The second part, `expires_in_seconds`, is an optional number that limits the file's lifetime. It counts seconds from the moment of upload until the file expires. Expiry is irreversible, because the file's bytes then become permanently unavailable. The accepted range runs from 3600 (one hour) to 7776000 (ninety days), and both ends are allowed. A file meant to last one day would be sent with these two parts:

```bash
-F 'file=@/path/to/file' \
-F 'expires_in_seconds=86400'
```

Of the two parts, `file` decides what is stored and under which name, while `expires_in_seconds` decides when the stored bytes stop being available.